A 150KB document of project notes will not fit in one file of a Claude Managed Agents memory store, the public beta collection of text that persists across sessions. The ceiling per file is 100KB, and the preferred arrangement is many small files in any case, so the notes are better divided, with each piece at its own `path`. Every such file is what the platform calls a memory. It is scoped to its store and has an ID starting with `mem_`.